Time that a session spends idle with a `requires_action` stop reason never counts toward the idle limit of a self-hosted Claude Managed Agents worker (beta). Other idle time does, and after 60 seconds of it `EnvironmentWorker` finishes with the session by default. Pass `None` in Python, `0` in TypeScript or `new(time.Duration)` in Go to remove the limit. For a five-minute wait, the values are `300`, `300_000` and `anthropic.Ptr(5 * time.Minute)` in the same language order. The option is `max_idle` (TypeScript: `maxIdleMs`; Go: `MaxIdle`).

```python
worker = EnvironmentWorker(
    client,
    environment_id=environment_id,
    environment_key=environment_key,
    max_idle=None,
)
```